In the Anthropic Go SDK, `System` is the message request field that holds the system prompt, and its type is `[]anthropic.TextBlockParam`, a slice of text blocks. Each block has a `CacheControl` field used for prompt caching. Setting `CacheControl` on the last block in the slice caches the request's tools and its system prompt together.

```go
System: []anthropic.TextBlockParam{{
    Text:         longSystemPrompt,
    CacheControl: anthropic.NewCacheControlEphemeralParam(),
}},
```

This slice has one block, so that block is the last one and carries the marker.